The editor's autocomplete offers no `status` field on a tool result, and a developer at a catering company wonders whether she misread how it works. Her menu-planning agent on `claude-sonnet-5-5` should keep helping the chef while a supplier price check runs for minutes.

She read it correctly. Async tools on the Messages API use two shapes:

```json
{ "type": "wait_20261101", "name": "wait" }
```

```json
{ "type": "tool_result", "tool_use_id": "toolu_01", "content": "Price check started.", "status": "running" }
```

The first declares the wait tool in `tools`, and the second is a running result, which leaves the call open. The latest version of the SDK has the types for both the `status` field and the wait tool, and an older installed version may lack them. She should move to the latest version. A coding assistant that finds the types missing should ask her before upgrading the SDK.